What string goes in the `model` field of a request to Claude Platform on AWS? These are the available values:

- `claude-haiku-5-5` and `claude-haiku-4-5` (Claude Haiku 5.5 and 4.5)
- `claude-sonnet-5-6`, `claude-sonnet-5-5`, `claude-sonnet-5` and `claude-sonnet-4-6` (Claude Sonnet 5.6, 5.5, 5 and 4.6)
- `claude-opus-5-6`, `claude-opus-5-5`, `claude-opus-5`, `claude-opus-4-8`, `claude-opus-4-7` and `claude-opus-4-6` (Claude Opus 5.6, 5.5, 5, 4.8, 4.7 and 4.6)
- `claude-opus-4-5` (Claude Opus 4.5, which is deprecated)
- `claude-fable-5-2`, `claude-fable-5-1` and `claude-fable-5` (Claude Fable 5.2, 5.1 and 5)